**Q: Do we need brand-new data rules for everything staff put into Claude?**

Mostly not. When an organization adopts Claude on a Team or Enterprise plan, staff generally give it data the organization already has: the spreadsheets, documents and notes they handle every day. Most of that information already falls under rules you have today.

The new element is the conversation history, meaning what staff asked and what Claude answered. That's where to focus your attention. The questions to settle about it are whether it's used to train models, who can see it, how long it's kept and where, and what changes when you connect other tools to Claude.